**Q: Can someone just show me the shortest realistic way to ask Claude one question from Go?**

Call `client.Messages.New` from the Anthropic SDK for Go. This program asks "What is a quaternion?" and prints the reply, with the API key taken from the `ANTHROPIC_API_KEY` environment variable:

```go
package main

import (
	"context"
	"fmt"

	"github.com/anthropics/anthropic-sdk-go/v2"
)

func main() {
	client := anthropic.NewClient()
	message, err := client.Messages.New(context.TODO(), anthropic.MessageNewParams{
		MaxTokens: 1024,
		Messages: []anthropic.MessageParam{
			anthropic.NewUserMessage(anthropic.NewTextBlock("What is a quaternion?")),
		},
		Model: anthropic.ModelClaudeOpus5_6,
	})
	if err != nil {
		panic(err.Error())
	}
	fmt.Printf("%+v\n", message.Content)
}
```

The request sets `MaxTokens` to 1024, holds one user message, and names the model with the constant `anthropic.ModelClaudeOpus5_6`. Swap in your own question text, and run it on Go 1.25 or later.